# Worked Example: An MCP Interest Group Sorts Five Questions

Priya helps run an Interest Group (IG) in the Model Context Protocol (MCP) project. She has five open questions and wants to know which of them involve the Governance Working Group (WG).

**"Can we reorder our priorities for the next few meetings?"** Her group settles this itself. Every WG and IG runs its own meetings, prioritisation, and member coordination.

**"What requirements do our meetings have to meet?"** This is a framework question. The Governance WG sets the framework that all groups inherit, namely the charter template, decision rights, and meeting requirements. Interest Groups route governance questions to the Governance WG, so Priya sends it there.

**"We agreed on something in a call. Is that a project decision?"** Priya asks the Governance WG about this too, because decision recording is in its scope. The group defines what counts as a project decision, who ratifies it, and how it is recorded across meeting notes, GitHub Discussions, and the SEP record. SEPs are the proposals used in the project's SEP process.

**"Can the Governance WG merge a wording change to our charter page?"** It cannot. WG and IG charter pages are gated to Core Maintainers by CODEOWNERS, so the Governance WG can propose a change but does not land it. The same restriction covers any page whose owner is assigned outside the Governance WG, where the group works in tighter collaboration with that owner.

**"A member asked how one of the MCP SDKs is governed."** Priya forwards this to the SDK Working Group, which owns per-SDK governance. The Governance WG's involvement is limited to coordinating with the SDK Working Group on the boundary between project-wide and per-SDK governance.